Rafael, a GIS analyst, finds two add-ons missing from Claude Desktop after his agency's move from a cloud provider to Claude Enterprise. One he had installed from the extension directory, and the other was a Python tool a colleague sent him as a file.

The migration skips two kinds of desktop extension. The first is any extension installed from the extension directory. The second is any extension with `"type": "uv"` under `server` in its `manifest.json`, a type that downloads its Python packages with the uv tool when it is installed. Rafael's Python tool has that entry.

He can add both kinds again in **Settings > Desktop app > Extensions**, provided his organization's extension policy allows them. For the extension that came from a `.mcpb` file, he needs that file, so he should find it or ask his colleague.